**Bundle Domains and Bundle Targets in the Claude Tag API**

In Anthropic's beta Claude Tag API, a Bundle carries instructions and holds Plugins, GitHub repositories, credentials and domains. Two kinds of record beneath a Bundle answer different questions. A Bundle Domain allows or blocks requests to hosts in the sessions that can use the Bundle. A Bundle Target records a Slack channel or Slack workspace that the Bundle is attached to.

Three operations share the path of a single Bundle Domain, `/v1/organizations/claude_tag/bundles/{bundle_id}/domains/{domain_id}`. Get Bundle Domain (`GET`) returns it. Update Bundle Domain (`POST`) changes it, and the identifier stays the same. Fields omitted from an update keep their values, and this holds inside `match` as well. One change needs more input: an update that changes `action` must also send `ports`, `methods`, and `path_patterns`. Delete Bundle Domain (`DELETE`) removes the record, and the requests that it allowed or blocked are then decided by whatever else covers them.

Targets live under `/v1/organizations/claude_tag/bundles/{bundle_id}/targets`. Attach Bundle, a `POST` to that path, links the Bundle to a Slack channel or workspace. Attachment to a workspace makes the Bundle usable in that workspace and in every channel in it. The destination must already be set up, because attaching never sets a channel up. A group direct message takes no Bundle, and the attempt returns 400.

List Bundle Targets, a `GET` on the same path, shows the attachments newest first by `created_at`. The list covers only channels and workspaces that the organization owns. Where a Bundle is attached to anything else, no Bundle Target exists for that attachment.